To make a coding agent deploy its CDK infrastructure first and only then continue with the backend, the long-horizon coding agent demo built for AWS re:Invent 2025 revised its prompts. The edits landed in `claude_code.py`, `prompts/system_prompt.txt` and `prompts/canopy/system_prompt.txt`. Every SSM command, which previously lacked a region, gained `--region us-east-1` in the same change. The project's CLAUDE.md identifies this work as commit `3744400` of riv2025-long-horizon-coding-agent-demo, a repository that is now archived.